Mei has written a script that auto-answers one routine question from her team's design-system MCP server in Claude Code. Now the server sometimes asks other things, such as which component to rename, and she wants to answer those herself. She wonders what her script should return to step aside.

Her script is an Elicitation hook, which Claude Code runs when an MCP server requests user input mid-task. To leave a request to the user, the hook prints no output and exits with code 0. Claude Code then shows its interactive dialog, and the MCP server receives whatever Mei answers there.

```bash
#!/bin/bash
exit 0
```

The exit code matters: exiting with code 2 declines the request rather than passing it along. In Mei's script, every branch that does not recognize the question should end silently with exit code 0.